**Q: Tests are written. What prompt does Anthropic's agentic coding guide use to get the actual auth code?**

In the test-driven development example of Anthropic's guide "Scaling agentic coding across your organization," Step 3 asks Claude Code to build the implementation from the tests that already exist in `tests/test_auth_system.py`. The command reads:

```
claude-code --task "Implement the AuthSystem class to pass all the existing tests. Focus on security best practices for password hashing and JWT token management."
```

The prompt sets a target, which is passing every existing test, and names two priorities: password hashing and the management of JWTs (JSON Web Tokens). The response shown in the guide is a Python file named `auth_system.py`.